A team that wants fixes offered on its pull requests while still only watching the pull request review crew from anthropics/claude-quickstarts can set `offer_fixes = true` under `[review]`. Without that setting, the crew creates no suggested change, branch or stacked pull request, although every finding appears in its comment and the run's artifact holds the fixes with their tests. The check passes regardless of findings, and a run cut short or capped passes with a warning. All of this describes observe mode.